Three tiers of a museum audio-guide script writer use three Claude models: claude-opus-5-6 for exhibition essays, claude-sonnet-5-6 for gallery tours and claude-haiku-5-5 for captions. The developer wants declined requests passed automatically to another model and needs to know whether all three tiers qualify.

They do. Client-side fallback, the beta SDK middleware that retries a refused request on fallback models the developer lists, supports twelve models:

- Fable: claude-fable-5-2, claude-fable-5-1, claude-fable-5
- Mythos: claude-mythos-5-2, claude-mythos-5-1, claude-mythos-5
- Opus: claude-opus-5-6, claude-opus-5-5, claude-opus-5
- Sonnet: claude-sonnet-5-6, claude-sonnet-5-5
- Haiku: claude-haiku-5-5

Each of the guide's three model IDs appears here, so the developer can use the middleware for every tier. If a tier later switches models, the exact ID should be compared with these twelve, since support is given per version: claude-haiku-5-5 is the only Haiku model among them.